A publisher's tooling team has Claude Mythos 5 export layouts from a desktop typesetting application. A reorganization is moving all model traffic to Amazon Bedrock (bedrock-runtime), and the lead developer is checking whether the model name can stay the same.

The export job uses the computer use tool, through which Claude views screenshots and operates the mouse and keyboard. Claude Mythos 5 does not appear among the models listed for that tool on Amazon Bedrock (bedrock-runtime). Within the Mythos family, Claude Mythos 5.2 and Claude Mythos 5.1 are the listed options.

The full set with the tool available in the Messages API on bedrock-runtime has thirteen models: Claude Fable 5.2, Mythos 5.2, Fable 5.1, Mythos 5.1, Fable 5, Opus 5.6, Opus 5.5, Opus 5, Opus 4.8, Sonnet 5.6, Sonnet 5.5, Sonnet 5 and Haiku 5.5.